**Handling an address that has no scheme in browser use**

An address can arrive without a scheme when Claude uses the browser use tool (`browser_toolset_20260801`):

```json
{ "url": "example.com/pricing" }
```

Your application should load it as `https://`. Explicit `http` and `https` addresses are valid too, as are the history words `"back"`, `"forward"` and `"reload"`. Every other scheme, `data:` and `chrome:` included, gets an error result, and that refusal has to come from you because the API filters nothing. After loading, send a brief acknowledgment, accompanied by a `browser_state` block whenever the tab's title or URL differs from before. These rules define the `navigate` member.